`isError: true` on a `tools/call` result does not make a wrapping task `failed` under SEP-1686, the Model Context Protocol Tasks proposal created 2025-10-20. Because `tools/call` has its own error semantics, the task should still reach `completed` status, and the error details travel in the result structure of the original request type. The same guidance covers any other request type that carries its own error reporting. SEP-1686 is a historical record of the experimental tasks feature in the `2025-11-25` specification.